Suppose a company that gets Enterprise Frontier Safeguards (EFS) through a platform has a question about a Safety Case. The EFS FAQ doesn't address companies in that position, and the platform remains their contact. Being the contact doesn't always include the ability to act: there is one arrangement in which the company reviews its Safety Cases itself and the platform has no way to respond to them. That arrangement is the one where the customer holds their own bucket.